**Getting task and Code session titles into your collector**

Matching a readable title to a task or Code session from Claude Desktop on third-party (3P) takes two settings. First, `otlpDesktopLogLevel` must be `info` or `debug`, or the record isn't exported at all. Second, `userPrompts` must be listed in `otlpContentCapture`, or the record comes without the title text. Look for it among the desktop application's own events, under the `service.name` value `claude-desktop`, and use its Claude Code `session.id` to join it to other session data. The event is called `desktop_session_title_set`.